**Effort level in Claude Tag**

Effort level is a setting that Claude Code users can adjust on their own machines, but it isn't configurable in Claude Tag, Anthropic's hosted Slack app. Many local settings have a channel-wide counterpart that an admin controls, and this one doesn't. Every Claude Tag session runs at the default effort of the model it is using.